**Replies that end halfway through a file**

A coding agent for an online store's theme templates keeps returning truncated output from Claude Sonnet 5.5. The developer is puzzled, because the visible reply is well under the output limit she chose back when her requests involved no thinking.

Thinking explains the gap. On Claude Sonnet 5.5, thinking counts toward `max_tokens`, the Claude API limit on output, even when the thinking content is not returned in the response. A limit sized only for the visible reply can be partly used up by thinking, which cuts the reply off.

The limit needs room for both the thinking and the expected reply. For agentic coding such as this template editor, she should set `max_tokens` to 128,000, which is the maximum for Claude Sonnet 5.5, and stream the response.